**What do the four Enterprise Frontier Safeguards feature names on a user profile actually unlock?**

Each entry in `programs.efs.features` names something that your customer's traffic on Claude Platform is allowed to use under Enterprise Frontier Safeguards (EFS):

* `data_retention_exemption` covers models that normally require data retention.
* `cmek` covers an encryption key held by you, the platform, or by the customer.
* `storage` covers a bucket held by you or by the customer.
* `human_review_exemption` covers a workspace in which Anthropic Human Review is turned off.

Notice that the key and the bucket can be held by either party. Each feature reports `active` or `inactive` in its own `status`, which shows what the customer's approval covers.